**Q: A colleague insists that the `ce-plugins-2026-09-01` beta header is mandatory for Update Plugin. True?**

It is optional. The Update Plugin endpoint of the Claude Enterprise Plugins API (`POST /v1/organizations/plugins/{plugin_id}`) accepts `anthropic-beta: ce-plugins-2026-09-01`, so requests that send it are fine, but it isn't required. Dropping it comes with one condition: a request that lacks this beta header must include the `anthropic-version` header. A curl call without the beta header would carry this line:

```bash
-H 'anthropic-version: 2026-10-21'
```